Priya maintains a scheduling assistant for a dental clinic's front desk. She hard-coded exactly two round trips to Claude, because her first test question needed one tool. Now a question needing three lookups stops halfway, and a simple greeting triggers a pointless extra call.

A fixed number of calls cannot match what Claude needs. For multi-turn tool use with the Claude API, where Claude may request several tools in a row, the application needs a conversation loop that keeps going until Claude stops requesting tools. Each pass makes one decision. If Claude's response isn't asking for a tool, that response is the final answer and the loop ends. If it is asking for one, Priya's code runs the tool, sends back the result, and repeats. A greeting that needs no tool finishes in one pass, and the three-lookup question takes as many passes as it requires.